**Q: Isn't the one-hour cache lifetime still a beta in the C# SDK? I keep lumping it in with that context-1m beta.**

Those two had different statuses. Version 0.1.0 of the Anthropic C# SDK, released on 2025-10-27, made 1-hour TTL Cache Control generally available. TTL stands for time to live, meaning how long a cached entry lasts. As of that release, the one-hour option was no longer a beta. The same release separately added `context-1m-2025-08-07`, and that one was listed as a beta. Both items shipped in 0.1.0, which may be why they blur together, but only `context-1m-2025-08-07` carried beta status there.